**Review checklist for a morning-plant-pulse Operations page**

These checks test a page against the rules of the morning-plant-pulse skill in the Claude for Manufacturing plugin. The skill's engine, `pulse_compute.py`, writes `figures.csv` and `pulse_model.json`.

**1. Did the engine reconcile?** It prints a short summary, and on a subtotal that does not reconcile it lists the failed checks and exits 2. In that case only the printed `safety:` lines may be used. A run with `--safety-only` instead of `--out`, the way `daily-production-report` calls the engine, prints those lines and writes no files.

**2. Does every number have a row?** `figures.csv` lists each number once, in columns `id, figure, value, unit, period, source, filter`, and the prose and tables quote it. A page number with no row is a defect. An uncomputable value reads `not computable` and never 0.

**3. Do part labels match `status`?** The `today` key gives `comparable`, `not comparable, unit conflict`, `held out` or `no output recorded`. A unit-conflict part shows no variance.

**4. Are null OEE components explained?** OEE is overall equipment effectiveness. A null availability, performance or quality is not computable, shown with its `why_not`, never as 1.0.

**5. Are duplicates out of the totals?** A day with an unresolved duplicate in a part's output is excluded from that part's day, week (Monday to Sunday to date) and month (1st to the day) totals.

**6. Is the problem count right?** The numbered table equals `numbered` in `data_problems`, and its total equals `count`. `checked_nothing_wrong` stands apart, unnumbered and uncounted.

**7. Are commitments traced?** For `exceptions` (late job, machine down, quality hold, one-sided contradicted), the skill has Claude follow a null `commitment_impact` through `sales_order`. With `so_link` false, this sentence appears once, with the count: "commitment impact not traceable: no work order to sales order link in the ERP".